Before attempting a CAPTCHA or similar human check in the built-in browser, Claude is designed to ask the user. Responsibility for obeying a site's terms, automated-access limits included, rests with the user. Someone who wants to solve the check personally selects **Go to the page** in Claude Desktop and lets Claude know once finished. To have Claude leave it untouched, the choice is **Dismiss**. To authorize an attempt, the choice is **Let Claude try**, which some sites and tasks lack and which Team and Enterprise owners must allow first.